**The `x` key in Claude Code's subagent panel**

Pressing `x` on a selected row in the subagent panel, which appears below the prompt input in Claude Code, clears that row early. It applies to a background subagent that failed or that you stopped. Claude Code keeps such a row for 30 seconds, whereas the row of a subagent that finished successfully is removed immediately.